A platform engineer is scripting the setup of a connection for his team's tool servers. His draft creates the resource, throws away the response, and plans to fetch whatever secret it needs in a later step.

He is working with the MCP tunnels beta, and version 0.130.0 (2026-09-30) of the Anthropic TypeScript SDK changed what he should read and when. That release began returning the relay `token` in the create response, and the token is one-time. His script should therefore capture `token` from the response to the create call itself.

The same release added a `transport` object to Tunnel. This object is read-only, so the script can inspect it but does not set it. Support for MCP Tunnels first came to the SDK in version 0.112.0 (2026-07-16), and the 0.130.0 additions were part of the beta.